**Q: Our team wants to adapt the Long-Horizon Coding Agent Demo for an AWS account that runs real workloads. I assume it needs a security review first rather than a straight deploy. Is that fair?**

Yes, and the README of anthropics/riv2025-long-horizon-coding-agent-demo says so directly. It tells anyone adapting the code to treat it "as a starting point — not a production-ready template." Before deploying to any account that holds real workloads or data, it advises reviewing three things in particular against your own threat model: the IAM policies, the agent's command allowlist, and the test-verification gates. The repository is also archived, so no security patches will be made to it.